The `build-zoom-meeting-sdk-app` skill in the Zoom plugin for Claude includes a set of feature references for the Zoom Meeting SDK. They cover SDK JWT generation, bot authentication (ZAK vs OBF vs JWT tokens), programmatic breakout room management, AI Companion controls in meetings and webinar SDK features. Further references address joining multiple meetings or instances, a signature root-cause playbook, triage intake on what to ask first, and troubleshooting of common issues.